# Design note: how Stable MCP extensions are versioned

**Context.** A Model Context Protocol (MCP) extension reaches the Stable stage from Beta through a second Extensions Track SEP, the proposal type used for extensions. That SEP needs two independent, interoperating implementations, one on the client side and one on the server side, plus a conformance scenario. During Beta the extension has also kept a public list of known implementations and their feedback. A Standards Track SEP into the core specification is the alternative path out of Beta.

**Versioning model.** A Stable extension is published as revisions keyed to core protocol revisions:

```text
specification/stable/<name>/2026-07-28/
```

Once published, a revision is immutable. Edits accumulate in a `draft/` directory and take effect only when a new core protocol revision arrives. For any pair of peers, the extension behaves as defined for the protocol revision those two negotiate.

**Breaking changes.** A change is breaking when it would cause existing implementations to fail or behave incorrectly. The category includes:

- removing or renaming a field
- changing a field's type
- altering the semantics of existing behavior
- adding a new required field

For a Stable extension, such a change goes into `draft/` like any other, and the published `2026-07-28/` revision stays as it is.

**Identifiers.** The extension identifier, in the form `{vendor-prefix}/{extension-name}`, survives breaking changes. A new identifier such as `io.modelcontextprotocol/my-extension-v2` is reserved for one situation: old and new behavior must coexist under a single protocol revision.